**Adaptive thinking on Anthropic-managed Google Cloud**

*Our team uses Claude Models on Google Cloud (Anthropic managed), and we're looking at both plain message calls and Managed Agents. Where can we get adaptive thinking?*

Both APIs have it. On Claude Models on Google Cloud (Anthropic managed), adaptive thinking, meaning that Claude chooses for each request whether and how long to reason, is available in the Messages API and in Managed Agents with an identical model list. That list holds Claude Fable 5.2, 5.1, and 5; Claude Mythos 5.2, 5.1, and 5; Claude Opus 5.6, 5.5, 5, 4.8, 4.7, and 4.6; Claude Sonnet 5.6, 5.5, 5, and 4.6; and Claude Haiku 5.5. Compared with the Claude API's list, only Claude Mythos Preview is missing.